**My Java build broke after moving from anthropic-sdk-java 1.x to 2.x. It can't find `AutoPager` on my page class. Where did it go?**

It moved. Version 2.0.0 of the Anthropic Java SDK (anthropic-sdk-java), released on 2025-05-22, was a breaking release that extracted auto pagination into shared classes. If your code referenced the `AutoPager` class on a specific `*Page` or `*PageAsync` type, change it to reference the shared `AutoPager` and `AutoPagerAsync` types, which live under the `core` package. The same release also improved some class names as a breaking change, so other unresolved names in your build may come from those renames rather than from pagination.